Connecting an agent in Claude Managed Agents to an MCP (Model Context Protocol) server begins with telling the agent the server's address and giving it a name. For a server at `https://my-mcp-server.example.com/sse` called `my-tools`, a TypeScript caller writes an entry of type `url`. That entry belongs in the `mcp_servers` parameter of the beta method `client.beta.agents.create`.

```typescript
// inside client.beta.agents.create({ ... })
mcp_servers: [
  { type: "url", name: "my-tools", url: "https://my-mcp-server.example.com/sse" },
],
```